**What Claude Reads Before It Calls an MCP Tool**

An MCP server offers Claude tools, each with a text description and a schema of parameters. The `build-mcp-server` skill, part of the `mcp-server-dev` plugin in the anthropics/claude-plugins-official GitHub repository, includes a tool-design reference that classes both as prompt engineering. Its reasoning is that descriptions and schemas land directly in Claude's context and determine whether Claude picks the right tool with the right arguments. It traces most MCP integration bugs to vague descriptions or loose schemas.

The reference calls the description "the contract", because it is the only thing Claude reads before deciding whether to call the tool. The recommended style is a one-line manpage entry plus disambiguating hints. A good one covers what the tool does, what it returns and what it does not do, and that last part prevents wrong-tool calls. "Searches for issues." is the reference's bad example: it says Claude will call such a tool for anything vaguely search-shaped, even requests the tool cannot serve.

Similar tools need an extra sentence. Each description should say when to use the other tool:

```
get_user      — Fetch a user by ID. If you only have an email, use find_user_by_email.
find_user_by_email — Look up a user by email address. Returns null if not found.
```

Parameters get the same treatment. Text passed to `.describe()` appears in the schema that Claude sees, so the reference asks for it on every parameter. An optional parameter should carry a hint instead of standing bare:

```typescript
.optional().describe("Defaults to the caller's workspace")
```